**Q: I usually have several Claude Code sessions open, and `claude mcp add` keeps giving up without saving the server. Can I make it more patient?**

You can. When other Claude Code processes hold the lock on `~/.claude.json`, `claude mcp add` and `claude mcp remove` wait about 10 to 20 seconds, then stop without writing. Set the environment variable `CLAUDE_CODE_CONFIG_LOCK_WAIT_MS` to a longer wait in milliseconds and run the same command again. A value of `60000` waits up to a minute:

```bash
CLAUDE_CODE_CONFIG_LOCK_WAIT_MS=60000 claude mcp remove example
```

Claude Code didn't read this variable before v2.1.318. If the file is read-only or sandbox-protected, the fix is different: make it writable, or run the command outside the sandbox.